**Meaning of `the request cannot be approved for this organization`**

The text `the request cannot be approved for this organization` is an `error_description` that accompanies `access_denied` in Claude Platform OAuth linked billing (beta). Unlike `the user declined the request`, which covers several causes, it identifies the problem: the Claude organization that the person selected can't approve the app. Ask the person to select another organization.